Staff at a regional museum type requests into an open text box that Ingrid, the IT administrator, connected to the Claude API. One person wants loan records compared, another wants an exhibit schedule rearranged. Each time she scripts a fixed sequence, somebody asks for something it doesn't cover.

Ingrid's situation calls for an agent. An agent gives Claude a goal and a set of tools and expects Claude to figure out how to complete the goal through them. Agents are the choice when a developer isn't sure exactly what task or task parameters will be given to Claude, which describes her text box. Her fixed scripts were workflows, series of calls with predetermined steps, and those fit when the exact flow can be pictured ahead of time. She supplies Claude with tools and passes along each request as the goal.